**Fetching one Zoom recording file as a stream**

Fetching a single recording file from Zoom combines an authenticated GET request with a streamed response. With axios, authentication is the header below, and streaming is the option `responseType: 'stream'`:

```javascript
headers: { 'Authorization': `Bearer ${accessToken}` },
responseType: 'stream'
```

The address comes from the file object, which carries `file_type`, `file_extension` and `recording_start` as well. The field that holds it is `download_url`, passed as `url: file.download_url` in the Recording Download Pipeline examples of the partner-built Zoom plugin in anthropics/knowledge-work-plugins.